Linked billing gives the Claude Platform user profile a second job. Ordinarily a user profile, created once for each end customer who uses Claude through your product, lets Anthropic tell that customer's requests apart from others. If your platform uses Linked billing, the same profile is also how you identify the customer to bill. User profiles on their own change neither billing nor pricing.